**Q: How does the memory tool in Claude's beta Messages API express swapping one piece of text for another inside an existing file?**

It uses the `str_replace` command, whose type is `BetaMemoryTool20250818StrReplaceCommand`. Three string fields accompany `command: "str_replace"`. The `path` field names the file where text should be replaced, `old_str` is the text to search for and replace, and `new_str` is the text to replace it with. None of the three is marked optional. This example changes a status line:

```json
{
  "command": "str_replace",
  "path": "notes.txt",
  "old_str": "status: draft",
  "new_str": "status: done"
}
```

The command finds its target by the text in `old_str`, and it has no line number field.